Processing delays mean that a Zoom cloud recording may not be available at the moment its meeting ends. A developer who builds automatic ingestion of recordings and assumes immediate availability is making one of the common mistakes in this kind of integration. That assumption is one of three pitfalls named in the recording pipeline example of the Zoom plugin, a Claude plugin for Zoom integrations found under `partner-built/zoom-plugin` in Anthropic's knowledge-work-plugins repository on GitHub.